# Questions about sorting latency changes on the Claude API

**What does it mean to group latency changes by risk?**
Each change that makes a Claude API workload faster (a latency lever) puts something different at stake. Three groups cover them: request and display settings, loop and output changes, and tradeoffs.

**Which levers leave the model's ability alone?**
The request and display settings: prompt caching, streaming and thinking display. Their goal is a shorter wait, or a shorter visible part of the wait, with no change in what the model can do.

**Which levers have a price?**
The tradeoffs. Fast mode, effort, model choice, switching thinking off and limits on the longest task all buy seconds, and the payment is dollars, capability or answers.

**What sits between those two groups?**
Loop and output changes, which cover input tokens, the agent loop and output tokens.

**Is there a recommended test order?**
If nothing else dictates one, test request and display settings first, loop and output changes second, and tradeoffs last.

**Can the first group ship without testing?**
No. Every kind of lever goes through the eval, meaning the set of test cases that measures quality on the application's own tasks. That includes caching, streaming and thinking display.

**How many seconds will a given lever save?**
A general expectation cannot say. It tells you which way latency should move, not how far. The actual seconds vary with the model, the workload, traffic load, the time of day and the network, so the size of a gain has to be measured on the workload itself.